Two freelancers compare notes after both fail to get Claude Code to batch its commands into scripts. Dan's session says `it isn't open to your account yet`. Ola's says `Anthropic has turned it off for now`.

Both reasons follow the line `Code Mode (experimental) isn't available`. Code Mode is the experimental feature in which Claude writes JavaScript that makes several tool calls at once.

Dan's reason and its sibling, `it isn't open to your account in this version`, have the same fix. If his Claude Code version is older than v2.1.323, he updates. Otherwise he checks his network connection and starts again, and if the reason stays, he tries another day.

Ola has two options: update Claude Code, or start again later. After any change, each of them starts a new session.